Higher cost, slower processing and reduced effectiveness from Claude all come with very long prompts. These drawbacks apply in addition to the hard cap on how much text Claude can handle, so a large document that fits can still be a poor thing to send whole. They are the downsides of the include-everything approach, in which a document's full text goes into the prompt, as opposed to Retrieval Augmented Generation (RAG), which sends only relevant parts.